**`permissionDecision` for Claude Code PreModelSwitch hooks**

`permissionDecision`, paired with `permissionDecisionReason` inside a `hookSpecificOutput` object, gives a PreModelSwitch hook finer control over a requested model switch in Claude Code v2.1.251 or later. The shape is the same as on PreToolUse. `"allow"` lets the switch proceed and skips the confirmation that Claude Code shows while the prompt cache is warm. `"deny"` cancels the switch. `"ask"` prompts the user to confirm. PreModelSwitch does not accept `"defer"`, `updatedInput` or `additionalContext`.

```json
{
  "hookSpecificOutput": {
    "hookEventName": "PreModelSwitch",
    "permissionDecision": "allow"
  }
}
```